**When the upstream service does not answer**

Rashid runs the tooling for a roofing contractor, whose crews check storm warnings through Claude for Desktop. His Model Context Protocol (MCP) tool returns an empty string whenever the weather request fails, so an outage looks the same as a quiet day.

The Python MCP SDK (2.4.0 or higher, Python 3.11 or higher) has a dedicated way to report failure: raise `ToolError` with a message. The `get_alerts` tool in the MCP weather server tutorial raises it in two cases, when the National Weather Service request returns no data and when the data has no `"features"` key. Below, `data` is the parsed response (`None` if the request failed) and `state_code` is the uppercased state. A state with zero alerts is a separate case, which the tutorial treats as a normal result with an empty list.

```python
from mcp.server.mcpserver.exceptions import ToolError

if not data or "features" not in data:
    raise ToolError(f"Unable to fetch alerts for {state_code}.")
```